**Before and after: Claude Code behavior changed in 2.1.234 and 2.1.233**

The table compares earlier Claude Code behavior with what version 2.1.234 introduced. Remote Control is the feature that connects a session to clients such as a phone or claude.ai/code.

| Area | Before 2.1.234 | From 2.1.234 |
|---|---|---|
| Signing the computer in to a different claude.ai account or organization during Remote Control | A misleading HTTP 404 appeared hours later. | The running session stops within seconds and says why. |
| Loading the built-in `claude-api` skill | It cost ~200k+ tokens of context. | It costs ~25k tokens, since reference docs load on demand. |
| Auto-generated session titles | They restated the request, as in "Fix the login button on mobile". | They are short, specific names, as in "Login button bug". |
| Esc in fullscreen mode | It cleared a mouse text selection. | It interrupts or dismisses as usual, and the selection stays highlighted. |

Version 2.1.234 brought three further behaviors. A session continues automatically when a claude.ai usage limit resets, unless "Continue automatically at usage limit" is turned off in `/config`. Effort picks made on a phone or on claude.ai/code apply to terminal- and Desktop/VS Code-hosted sessions, and the session publishes its effort level to connected clients. The user's own prompts render markdown in the transcript (highlighted code blocks, inline code, lists) as replies do.

The preceding version, 2.1.233, improved two diagnostics. Print mode writes a `[claude-code:unrecognized_model]` line to stderr when a request uses a model ID that Claude Code doesn't recognize, and a `modelOverrides` mapping silences it. The `claude plugin validate` command also covers a bare `.claude/skills` directory, reporting any SKILL.md file whose frontmatter fails to parse.